`toFile()` converts a read stream, a `Buffer` or a `Uint8Array` into a value that upload parameters in the Anthropic TypeScript SDK accept. Call it with `await`. The content comes first, a name comes second, and an options object holding `type` (the content type) comes last. In the stream example below, the name is left as `undefined`.

```typescript
import fs from "node:fs";
import Anthropic, { toFile } from "@anthropic-ai/sdk";

const client = new Anthropic();

await client.files.upload({
  file: await toFile(fs.createReadStream("/path/to/file"), undefined, {
    type: "application/json"
  })
});
```